An owner at a comic-book reader startup removes an old branch-office range from the company's trusted addresses, expecting all Claude activity from that office's developer to halt at once. Hours later, his work is still running.

The Claude Enterprise IP allowlist (beta) blocks access from unlisted IP ranges, but it doesn't end work already in motion. If Claude is working on a task in a chat when a user is blocked, that task can continue for up to 24 hours. From outside the list, the user can't open or control the chat.

Cloud scheduled tasks have no time limit: they keep starting runs on schedule or on GitHub events. This holds for scheduled tasks in Cowork, in the unified Claude experience, and for Claude Code cloud scheduled tasks. The blocked developer can't open or change them in the Claude apps from outside the list.